**Q: What's in the morning report that the Claude for Manufacturing plugin puts together?**

A: The morning production report comes from the daily-production-report skill in the Claude for Manufacturing plugin. Its contents include output against plan, broken out by line, cell and product. The report also gives OEE (overall equipment effectiveness) with its three components, availability, performance and quality, shown separately, so a reader can see each one by itself. A downtime log is included too, and it is ranked in more than one way, with minutes being one of the rankings.